A consultant drafts a recommendation: require staff to send follow-up messages to Claude, because "Anthropic proved that iterating makes people more critical." His evidence is Anthropic's AI Fluency Index (February 2026), where Claude.ai conversations with iteration and refinement were 5.6x more likely to involve users questioning Claude's reasoning.

The word "proved" overstates the finding. The relationships in the index are correlational. Anthropic stated that it does not know whether one behavior causes another, or whether both reflect a common underlying factor such as task complexity or user preferences. Whether encouraging iterative conversations leads to greater critical evaluation was listed as a question for future research.

The consultant can accurately write that iteration and refinement, meaning building on earlier exchanges instead of accepting the first response, was strongly associated with other fluency behaviors, and that the report recommends staying in the conversation.